Security, compliance, testing and uniform quality over thousands of APIs and screens are what enterprise customers expect from a modernization, and generated code alone does not supply them. Meeting those expectations meant linking six activities: legacy analysis, business logic extraction, code generation, testing, verification and quality management. The piece that links them is a harness, an engineering orchestration layer that the LG CNS Build Center constructed around Claude Code.